**How do I get tool calls that conform to my `input_schema`?**

A custom tool in the Claude API describes its arguments in an `input_schema`, and your code reads those arguments from the `tool_use` block that Claude returns. To have the calls follow the schema you wrote, put one more field in that tool's definition and set it to true. The field is `strict`, written `strict: true` (or `"strict": True` in a Python dictionary), and the feature it enables is called strict tool use.